**Q: I've heard I don't need to type the slash command for prospect intake in Claude for Financial Advisors, and that saying "I have a new prospect" is enough. True?**

Yes, that phrase is one of the listed triggers. The prospect-intake skill in Anthropic's plugin lists direct requests such as "prospect intake", "/prospect-intake", "new prospect intake", "clean up [prospect]'s statements", "process [prospect]'s files" and "what to expect note for [prospect]". It also lists the ways an advisor brings up a prospect before any file exists: "I met with a potential client/customer", "[name] is interested in becoming a client", "I have a new prospect" and "how should I proceed with [name]". The bracketed words stand for the person's name.